**A single warning in the log, or silence in Go**

Every Claude SDK with refusal fallback except Go writes one warning when requests run with nothing to remember an earlier handover. Go shows the same behavior without the message: the originally requested model is tried first on every request. The missing piece is a `BetaFallbackState` for the client-side refusal fallback middleware (beta), which records the entry that took over. A Go program creates one with `&betafallback.BetaFallbackState{}` and passes it using `betafallback.WithBetaFallbackState(state)`.